**`claude_code_security_vulnerability_fix_session_created`**

This activity in the Compliance API feed, `GET /v1/compliance/activities`, records that a Claude Code remediation session was created for a Claude Code Security vulnerability finding. `scan_id` is the tagged ID of the scan the finding belongs to, and `session_id` is the ID of the new remediation session. The optional `access_via` field says how the actor was authorized. It is absent when no project relationship was involved and on events recorded before the field was introduced.